Grain means what a single row of a table stands for, phrased as "one row per what". Identifying it is one of five things to settle about a table before any analysis. The other four are the number of rows and columns, the primary key and whether it is unique, the time of the last update, and how far back the data reaches. All five come from `/explore-data`, a skill that Anthropic publishes in the data plugin of its knowledge-work-plugins GitHub repository.